Past roughly 30–50 available tools, Claude becomes worse at picking the correct one. A developer whose Claude API application has outgrown that range can keep accuracy high by having Claude see a small, relevant group of definitions, fetched when needed, in place of the whole library. This approach holds up across thousands of tools, and Claude Platform provides it through the tool search tool, which Claude 4.5 and later models support.